**Installing an exact or stable Claude Code version on macOS, Linux, or WSL**

Suppose a developer on Linux needs Claude Code 2.1.89 and not the newest build. Appending the number to the native install command does it:

```bash
curl -fsSL https://claude.ai/install.sh | bash -s 2.1.89
```

If the goal is the stable release channel, the word `stable` goes in the same spot:

```bash
curl -fsSL https://claude.ai/install.sh | bash -s stable
```

These commands work the same way on macOS and in WSL. In each case the value reaches `install.sh` through `bash -s`, which replaces the plain `bash` used for a default install.